**Examples for recording, chat, captions and breakout rooms**

Developers who want to manage breakout rooms with the Zoom Meeting SDK for Windows are pointed to BreakoutDemo by the Zoom plugin's zoom-meeting-sdk-windows skill. Closed captioning or live transcription leads to CaptionDemo, and chat inside a meeting leads to ChatDemo. Recording a meeting locally as an MP4 file has its own entry in the skill's list of available examples, under the name LocalRecording.